**IPv6-only MCP server behind a Claude Enterprise MCP tunnel**

*Our newer services only listen on IPv6. Will the tunnel reach an MCP server there?*

It won't. In a Claude Enterprise MCP tunnel stack, the proxy is the part that opens connections to your MCP servers, and it does so over IPv4 only. An MCP server that is reachable solely by IPv6 needs an IPv4 address that the proxy can connect to. When you pick that address, check it against the proxy's allowed ranges too. The default permits only the RFC 1918 private ranges, and the proxy logs `IP validation failed` for an address outside what is allowed. Another address range can be allowed if you need it.